Under workload authorization grants (WAG), a self-hosted Claude Managed Agents server obtains an OAuth access token for each agent, so you don't supply a token. The feature is in beta and applies to MCP servers that an OAuth authorization server protects. The server first signs a grant, which is a short-lived JSON Web Token (JWT). It then exchanges that grant at the authorization server guarding the MCP server and receives the access token.